**What's actually in a Claude API user profile, and when does Anthropic get rid of it?**

A user profile (`/v1/user_profiles`) is metadata about one of your end customers. It contains no prompts and no outputs. The profile data you send is retained according to Anthropic's standard policy until you delete the profile.

The user profiles API is not eligible for zero data retention (ZDR), in either the Legacy form or the beta Enterprise Frontier Safeguards form, and it is not a HIPAA-eligible service. HIPAA-enabled organizations can still use it, on one condition: protected health information (PHI) must not be included in the profile data they send.